An engineer on a warehouse inventory system keeps a long switch over HTTP status numbers to decide what operators see when a Claude API call fails. The Anthropic Java SDK already raises a distinct exception per status, in the `com.anthropic.errors` package, so catch blocks can replace the switch:

| Status | Exception |
| --- | --- |
| 400 | `BadRequestException` |
| 401 | `UnauthorizedException` |
| 403 | `PermissionDeniedException` |
| 404 | `NotFoundException` |
| 409 | `ConflictException` |
| 413 | `ContentTooLargeException` |
| 422 | `UnprocessableEntityException` |
| 429 | `RateLimitException` |
| 504 | `GatewayTimeoutException` |
| 529 | `OverloadedException` |
| Every 5xx, such as 500, 504 and 529 | `InternalServerException` |

A class catches its subclasses too. If operators should see a specific message for 504 or 529, place `GatewayTimeoutException` and `OverloadedException` before `InternalServerException`, which would otherwise take them.